**If I add a partner agency's tenant ID to our `Anthropic-Allowed-Tenant-Ids` header, will our staff be able to get into that agency's Claude for Government tenant?**

Not from the header alone. A tenant restriction in Claude for Government works in one direction: it can reduce access but never expand it. Listing the partner's tenant ID means that your proxy's allowlist no longer blocks that tenant from your network. Each person still has to present valid credentials for a listed tenant, so staff who don't already belong to the partner's tenant gain nothing from the change.